Flexible guidance, dependable execution and fact lookup are three separate needs, and Claude Platform meets each with its own kind of file. Advice about a workflow goes into Markdown instructions. A step where reliability matters goes into executable code that Claude runs with bash. Facts to be consulted, for instance a schema or a template, go into reference resources. The division comes from the filesystem model behind Agent Skills, where a Skill is a directory and Claude accesses its bundled files only when they are referenced.